**Q: Who sends the notice when a study is halted, per the sample wording in the clinical-trial-protocol skill's FDA template?**

A: The party that suspends or terminates the study sends it. The example text in Section 10.1.2 of FDA-Clinical-Protocol-Template.md (anthropics/healthcare repository) says a study may be temporarily suspended or prematurely terminated "if there is sufficient reasonable cause." The notification is written and documents the reason. Its recipients appear in angle brackets, which mark information the protocol author fills in; the placeholder names study participants, the investigator, the funding agency, the Investigational New Drug (IND) or Investigational Device Exemption (IDE) sponsor, and regulatory authorities. Participants are also contacted, as applicable, and told of changes to the study visit schedule. The wording is a guide to customize as needed.